A recipe screen needs a title string and a minute count, not a paragraph. To get a struct like that from Claude on Apple's OS 27 betas, a Swift app using the beta Claude for Foundation Models package relies on structured outputs, provided the model supports them. Describe each field with `@Guide(description:)`, mark the struct `@Generable`, and pass it as `generating:`. The result sits in `response.content`.

```swift
@Generable
struct Recipe {
  @Guide(description: "Dish name") var title: String
  @Guide(description: "Cooking time in minutes") var minutes: Int
}

let response = try await session.respond(to: "Suggest a pasta dinner.", generating: Recipe.self)
print(response.content.title)
```